**Memory stores in Claude Managed Agents**

An agent without memory meets every user as a stranger. A shopper who explains on Monday that she wears a medium, spends under $200 and avoids animal leather has to explain it all again on Friday. Memory in Claude Managed Agents removes that repetition. During a session Claude writes down what is relevant, and the notes are waiting when the same person comes back.

The notes live in a *memory store*, a named container for text files that is scoped to your workspace. Production deployments typically give each end user a store of their own and record in their own database which store ID belongs to which user ID.

Two parties can reach the files in a store:

- **The agent.** Once a store is attached to a session, it shows up inside the agent's environment as the directory `/mnt/memory/{store-name}`. Claude works with it through its standard file tools, reading and writing files there.
- **Your application.** The REST API gives it full read and write access to those same files. It can seed a store with facts that are already known, audit what the agent has recorded, or export the whole contents to your own systems.

As of April 24, 2026, when the Claude Cookbook guide "Build agents that remember your users" was published, memory stores were part of the Claude Managed Agents public beta, and the API may change before general availability. Requests need an `anthropic-beta` header, which the Python SDK supplies automatically for every method under `client.beta`.